A bookkeeping helper for small shops asks Claude for a conversation summary while the shop owner continues typing. The code replaces old messages with whatever the summary call returns, and a reviewer asks what happens when the call returns something that isn't a summary.

For background compaction on Claude Platform (beta, header `compact-2026-09-04`, select models), the answer lies in `stop_reason`. Only the value `"compaction"` means a summary block was produced. Any other value means there is no summary, and the request counts as failed. The application then keeps its full history untouched. In Python, where `summary` is the response and `sent` is the number of messages the request held, the guard looks like this:

```python
if summary.stop_reason == "compaction":
    history[:sent] = [{"role": "assistant", "content": summary.content}]
```

After a failure nothing is pending, so the helper is free to start a new compaction request.